A production Zoom Meeting SDK Web page that loads third-party content may see it break under `Cross-Origin-Embedder-Policy: require-corp`. The partner-built Zoom plugin for Claude, found in Anthropic's knowledge-work-plugins repository, describes an alternative that still enables SharedArrayBuffer, JavaScript's shared-memory API, with better third-party compatibility and identical browser support. It keeps `Cross-Origin-Opener-Policy: same-origin` and sends `Cross-Origin-Embedder-Policy: credentialless` instead, and the plugin names it the credentialless headers method.